**Installing a Claude for Legal plugin in Claude Cowork**

Claude Cowork installs plugins from Claude for Legal (the GitHub repository `anthropics/claude-for-legal`) in three steps. Open the **Cowork** tab, click **Customize** in the left sidebar, and click **Browse plugins** to install the ones you want. As an alternative to browsing, you can upload a custom plugin file, which is any plugin directory zipped up. Once a plugin is installed, its skills fire automatically when they are relevant, typing `/` gives access to its slash commands, and its scheduled agents run on the cadence set in their frontmatter.